The `time_bucket_width` parameter of Claude Platform's Usage and Cost Analytics API (beta) has no default value. Leave it off and the range isn't divided by time: every combination of `group_by[]` values becomes one row spanning the whole range, and `order_by` ranks those rows with the largest first.

```
GET /v1/organizations/analytics/usage?starting_at=<start>&group_by[]=api_key_id
```

This request yields a single row for each API key, covering the full period.